A researcher's SSH session in Claude Desktop fails with `DSA keys not supported`. Running `ssh-add -l` lists her DSA key, so she needs to add a key of another type, ECDSA, next to it.

She creates the key in a terminal on her computer, which on Windows means PowerShell:

```bash
ssh-keygen -t ecdsa -b 384
```

She accepts the default file name. If `ssh-keygen` asks whether to overwrite a file, she enters `n` and uses her existing `id_ecdsa` key for the next steps. Then she loads the key into the SSH agent:

```bash
ssh-add
```

The DSA key stays where it is, including in the SSH agent, which may have her only copy. She still has to add the ECDSA key to each server that she reaches with the DSA key, check the login, and then quit and reopen Claude Desktop.